**`ending_at` for a full month (Python SDK)**

`ending_at` is exclusive in Claude Platform's beta Usage and Cost Analytics API, so a whole-month query sets it to the first instant of the following month. This Python call covers September 2026:

```python
client = anthropic.Anthropic()

rows = client.beta.organization.analytics.cost.list(
    starting_at="2026-09-01T00:00:00Z",
    ending_at="2026-10-01T00:00:00Z",
)

for row in rows:
    print(row.cost.amount)
```

September 30 is included in full, and nothing from October 1 is. With no grouping and no time buckets, the response is one row that totals the range.